**What the Poptin plugin for Claude includes**

The Poptin plugin for Claude ("Email Marketing & Pop Ups - Poptin" in the Claude marketplace) is made up of one connector and four skills. The connector, named Poptin, connects to `mcp.popt.in`. The skills are `analyze-poptin-performance`, `manage-poptin-audiences`, `manage-poptin-email-campaigns` and `manage-poptin-popups`, covering performance review, audience organization, email campaigns, and existing popups and forms respectively.